**Ten years of cert rotations taught me that if the chain verifies, you ship it. Is the tool-call test skippable when changing the CA behind a server cert we supplied for a Claude Enterprise MCP tunnel?**

Keep it. Checking the renewed certificate against the new `ca.crt` is an earlier step with its own purpose. The tool-call test, which sends a real tool call through the tunnel, is the checkpoint between serving the new certificate and revoking the old certificate authority (CA).

Timing matters too: run it when each install serves the new certificate, after the old one has stopped being served. A pass is what clears you to ask an Owner to revoke the old CA. Revocation makes requests fail immediately on any install still using that CA.